If precision outranks storage savings in a search project built on Voyage AI embeddings, nothing needs to be changed from the default. Out of the box, every value in an embedding vector is a single-precision floating-point number occupying 4 bytes, and no other format matches it for precision or retrieval accuracy. That default corresponds to `output_dtype="float"`. The same parameter also takes `int8`, `uint8`, `binary` and `ubinary`, which give lower-precision output on the Voyage AI models that support them.